**So I heard Claude's prompt cache has a short option and a long option. I'm new here, how do I pick?**

Start from the default. A prompt cache entry on the Claude API has a minimum lifetime, or TTL, of 5 minutes, and that lifetime is refreshed each time the cached content is used, so steady traffic keeps the entry alive. Anthropic also offers a 1-hour cache TTL for cases where 5 minutes is too short. A typical case is a request that produces a long response, where the next request might not start until the 5 minutes have elapsed. The longer option costs more to write: 2x base input tokens, compared with 25 percent more than base input tokens for a 5-minute write.